Felicia Curcuru, co-founder and CEO of the child welfare technology company Binti, described the paperwork load on social workers in Anthropic's customer case study. She said: "Social workers spend hours interviewing a family in person. Then they have to go back to the office and spend 6-8 hours writing their notes and assessment of the interview." She added that they spend 50% or more of their time doing administrative work.